Dozens of car dealerships pay for a sales-email assistant that a software vendor runs on Claude through Amazon Bedrock. Some of them ask whether Anthropic's enterprise safeguards can be provided to them through the product. The vendor's developer opens the Bedrock setup instructions and starts drafting an onboarding flow from them.

Those instructions address a different case. The page "Enterprise Frontier Safeguards on Amazon Bedrock" is for an organization that uses Enterprise Frontier Safeguards (EFS) itself, with access and setup through AWS. A company that wants to make EFS available to its own customers follows "Offer Enterprise Frontier Safeguards on Amazon Bedrock" in its place.

Since the dealerships are the vendor's customers, the onboarding flow should be based on the "Offer" page. EFS on Bedrock is in beta.